Which number should a developer expect, a 14% time saving or a 43% one? Both come from the same Anthropic test of one Claude Opus 5.5 agent on the Claude API. The smaller figure, with a 9% cost reduction, describes the typical question; the larger, with a 37% cost reduction, is the average, pulled down when a few very long questions ended sooner. The benchmark was Humanity's Last Exam, and the change being tested was the elapsed-time technique: a sentence that time matters and a seconds marker like `[elapsed 252s]` before each request.